**Our Claude agent in Python logs tool exceptions and skips to the next call. Is that enough, or should failures be reported somehow?**

Report them. When a tool raises, send the error message back to the Claude API as a `tool_result` block with the error flag set. Wrap the execution in `try`/`except` so the agent loop survives. Below, `block` is the `tool_use` block being answered, `run_tool` is your dispatcher, and `tool_results` is the list you send back:

```python
try:
    result = run_tool(block.name, block.input)
    tool_results.append(
        {"type": "tool_result", "tool_use_id": block.id, "content": json.dumps(result)}
    )
except Exception as exc:
    tool_results.append(
        {
            "type": "tool_result",
            "tool_use_id": block.id,
            "content": str(exc),
            "is_error": True,
        }
    )
```

The exception text travels in `content`, and `"is_error": True` marks the call as failed, so Claude sees what went wrong.